**Are all three batch methods called the same way?**

*I'm writing a thin wrapper around `client.Messages.Batches` in C# and planned to put `await` in front of each call and return whatever comes out. Does that pattern fit everything?*

It fits two of the three. In the Anthropic C# SDK, `Create` and `Retrieve` are called with `await`, and each gives you a batch object. `ResultsStreaming` is consumed item by item with `await foreach`:

```csharp
// await: one batch object
batch = await client.Messages.Batches.Retrieve(batch.ID);

// await foreach: one result item per pass
await foreach (var item in client.Messages.Batches.ResultsStreaming(batch.ID))
{
    Console.WriteLine(item.CustomID);
}
```

`client.Messages.Batches.Create` follows the first form, taking a `BatchCreateParams`. Your wrapper's results method therefore needs a loop where the other two need a single awaited call.